Because Anthropic neither controls which tools a plugin developer offers nor can verify that the tools will behave as intended or remain the same, users are told to use plugins only from developers they trust. This caution covers tools such as `action__ADD_POLICY` and `action__APPROVE_RISK_V2`, and it appears on the Claude marketplace page for the Sprinto plugin at claude.com/marketplace/plugins/sprinto-mcp-plugins.